Setting `Cross-matter context:` to `on` in the practice-level CLAUDE.md of the privacy-legal plugin (Anthropic's claude-for-legal repository) permits limited reading between matter folders. According to the plugin's matter-workspace skill, a skill may then read files across matters only when the user explicitly asks it to, as in "compare our position on liability caps across the last five vendor matters". Even with the flag on, the default remains to load only the active matter unless the user asks for a cross-matter view.